# FAQ: fast mode, 1M context and Auto mode in Claude Desktop on 3P

These answers cover `inferenceModels`, the managed-configuration key that lists the models in the picker, and one related key.

**What does `supportsFastMode` give users?**
Set on a model's entry, it offers significantly faster output at the same model quality in Code, at a higher rate. Set it only if your provider offers fast mode for that model.

**Which providers deliver fast mode?**
Only the Claude API, Vertex AI or a gateway. On Vertex AI it works for Claude Fable 5.2, with `inferenceVertexRegion` set to `global`, `us` or `eu`.

**Why is fast mode missing although the attribute is set?**
An ID that ends in a date does not get it, nor does one that cannot be matched to a Claude model that has fast mode. When several entries name the same Claude model, all need the attribute or none gets fast mode.

**How do `supports1m` and `prefer1m` differ?**
The first adds a 1M-context variant to the picker and is for deployments that accept 1M-token context for the model. The second shows one option and requests 1M from the provider, with no effect unless the entry offers 1M.

**Can one key prefer 1M everywhere?**
Yes. `modelPrefer1mContext` (since version 1.28929.0) leaves only the 1M option for each model that offers one, meaning entries with `supports1m` or, without a list, models marked in the gateway's model list.

**What does Auto mode need on a gateway?**
Until its built-in check ends, the list must include `claude-sonnet-5`, or an Opus or older Sonnet entry tagged by tier.